**Change-request form: altering request behavior in a service that calls the Claude API**

Fill in this form before merging any latency change. It exists because of message threads, which let calls after a conversation's first send only new messages and which hold part of the request fixed.

**Field 1. Is a thread in use?** Attach a captured request exactly as it was sent. A search of the repository is not enough, because an SDK helper or tool runner can add `thread` by itself. If `thread` is present, also attach the byte size of the conversation's second request. A second request that carries only new messages is the evidence that the API accepted `thread`.

**Field 2. Does the change alter a setting mid-conversation?** Tick any that apply:

- a model router, which picks a different model for some calls
- a top-level change of effort
- a top-level change of thinking
- an edit to `system`
- an edit to `tools`

A tick marks a clash with the thread, since each item changes the request partway through while the thread holds part of it fixed.

**Field 3. Can one call go out twice?** A hedged request (a duplicate sent so that the faster reply can be used) does this deliberately. A client retry does it after a failure. Both clash with a thread, so list every place where the service hedges or retries.

**Field 4. Compatibility check.** Name each latency lever that will be active after the merge, including those already deployed. For every one, record two results: whether it respects the message thread field rules, and whether it appears among the features that threads do not support. Use the current documented rules for both, and do not improvise the `thread` field.